**Structured outputs handle JSON, but I need CSV rows with no lead-in from Claude Fable 5.2. What's left?**

The system prompt, which is the `system` field of your Messages API request. Claude Fable 5.2 (`claude-fable-5-2`) doesn't accept a prefill (a final `assistant` message that starts the reply), so end `messages` with a `user` message and let the system prompt do two jobs:

* **Format:** Describe the layout you want, such as comma-separated rows in a given column order. This is the approach for any format other than schema-following JSON.
* **Preamble:** Ask for a direct answer.

These are instructions, and they don't guarantee how the response starts the way a prefill does. Check the returned text in your code before you pass it to the CSV parser.